The build-guide skill in Anthropic's legal-clinic plugin asks a clinic's supervising attorney what reading level client communications should have. It is one item on the checklist for the practice-area guide that configures student-facing skills. The skill supplies a reference point with the question, stating that 6th grade is the usual target for legal aid.